Usage bundles, the discounted packs of prepaid usage credits for Claude, are available on four plans: Pro, Max, Ultra, and Team. Pro, Max, and Ultra subscribers buy them as individuals, while on a Team plan the purchases are made by Owners and Primary Owners. On each of these plans, usage credits have to be enabled before a bundle can be bought.